Priyanka owns a tutoring business and built a routine that emails parents about unpaid sessions. Her two assistants would like to use it, but neither knows the assumptions she made when setting it up.

The `build-agent` skill in Anthropic's Small Business plugin tells Claude to offer to share a new skill with the team, with approval, and to say what sharing means: who gets it, what data it can reach and what it can do unattended. Claude is also told to be specific about the risk when a skill sends, spends or writes. The skill calls one that emails customers, running for someone who did not build it and does not know its assumptions, "a real hazard." It recommends draft-only for shared skills that send anything, so the recommendation for Priyanka's assistants is a version that drafts the emails without sending them.